**A shared cache mixes tokens between clients**

A managed-services provider runs one worker for two customers with separate parent organizations. It caches its paging position under a single key, and calls to the Claude Compliance API local session list intermittently fail with a 400 `invalid_request_error`:

```text
The page parameter is not a valid cursor for this request.
```

The local session list and the local session messages endpoint (local sessions run on users' machines) return this for any `page` value they cannot decode. Causes include a truncated or altered token, a token issued by a different endpoint, and one issued under a different parent organization, which is what the shared key produces.

The provider should cache tokens separately per parent organization, endpoint, and session. The failed call is fixed by resending the unmodified `next_page` value to the endpoint and session that issued it.